**Leaving optional parameters off a Claude API request is the cheap path, isn't it? Ours carry neither `thinking` nor `effort`.**

Omitting them hands the decision to the model's defaults, and those defaults can raise cost in two ways. First, if the model's default runs thinking, you pay for output tokens that the visible response doesn't show, which makes thinking a hidden output-token line item. Second, default effort differs from one Claude model to another, so an unset `effort` can run a level higher or lower once you change models, with no other edit to the request.

Look up what your specific model does when both parameters are absent, using current documentation or the live Models API, and record that in the cost profile.